**I'm new to Zoom's API and want my app to share files in Team Chat. I assumed uploading a file and sending a file were the same call. Is that right?**

No, the Zoom Team Chat API lists them as separate operations. According to the Zoom plugin's `team-chat.md` reference in anthropics/knowledge-work-plugins, POST `/chat/users/{userId}/files` uploads a chat file (`uploadAChatFile`), while POST `/chat/users/{userId}/messages/files` sends a chat file (`sendChatFile`).

The Chat Files tag has four operations in total. The other two address a file by its ID: GET `/chat/files/{fileId}` gets file info (`getFileInfo`), and DELETE `/chat/files/{fileId}` deletes a chat file (`deleteChatFile`). Every path sits under the base URL `https://api.zoom.us/v2`.